`added_account_ids` and `removed_account_ids` are optional string arrays on the `claude_insights_report_sharing_updated` activity, which the Claude Compliance API returns from `GET /v1/compliance/activities` when the sharing of a Smart Report (an aggregate usage analysis) changes. `added_account_ids` lists the members whom this change granted access to the report. `removed_account_ids` lists the members whose access this change took away. Entries in both arrays are member IDs such as "user_01HX...".